**Someone on our board mentioned "the 4Ds" for working with AI at a nonprofit. What are they, and where do I learn them?**

They mean the 4D Framework, whose four parts are Delegation, Description, Discernment and Diligence. Claude Academy teaches it in a nonprofit setting through "AI Fluency for nonprofits," which uses the framework to build practical AI collaboration skills for nonprofit work. The emphasis is on skills you apply when working with AI on your organization's tasks. It appears under "Start here" in Claude Academy's Claude for nonprofits collection, so it is one of the suggested entry points for nonprofit staff and admins.